To stop people from switching Claude on or off, rewriting its instructions, picking a different model, or altering other Claude Tag setting values by hand, an organization can have claude.ai and Slack reject those attempts. The setting that does so is Claude Tag read-only mode. It suits Claude Enterprise organizations whose scripts or Terraform configuration manage these values with the Claude Tag API, currently in beta.